**Q: I added `identity: aws_credentials` to my Claude Code self-hosted Agent Proxy's secrets file. What's left to do so sessions actually use it?**

Two things remain. First, restart the self-hosted Agent Proxy. It reads the secrets file only at start, so restart after you add or change the entry.

Second, save a matching credential on claude.ai by adding a new custom connector to a bundle, under the same conditions that apply to saving a secret reference. Fill in these fields:

* **Credential type**: **AWS attached IAM role**, found in the list's **Self-hosted agent proxy** group
* **Allowed websites**: the hosts from that secrets file entry

Click **Connect** to finish. The proxy then signs those requests as its AWS identity, only for the entry's `allowed_hosts`.